Fixing the reason that sessions wouldn't start on Claude Code self-hosted runners with `--use-anthropic-git-proxy` is only the first part of recovery. Next, restart the runners on which those sessions failed. After that, the sessions themselves need action, which comes either from each creator sending a message in their session or from an Owner choosing **Retry**. Self-hosted environments are offered as a public beta on Team and Enterprise plans.